**spiffe-helper as a Kubernetes sidecar**

spiffe-helper, which fetches JWT-SVIDs (signed workload identity tokens) from SPIRE Agent, runs in Kubernetes as a sidecar beside the application container that calls the Claude API. The two share an `emptyDir` volume with `medium: Memory`, so the bearer SVID never reaches the node's disk. Mount the SPIRE Agent socket from the host into the sidecar, and mount the shared volume at `/var/run/secrets/anthropic.com` in both containers. The application container gets this environment variable:

```text
ANTHROPIC_IDENTITY_TOKEN_FILE=/var/run/secrets/anthropic.com/token
```